**Q: Which kinds of instruments is Claude's Instrument Data to Allotrope skill for, and what would I do with the results?**

Typical examples are cell counters, plate readers and spectrophotometers. Those three are illustrations and not a complete list. The skill takes the differing outputs of such instruments and standardizes them into a consistent format, either Allotrope Simple Model (ASM) JSON or a flattened 2D CSV.

The standardized data is meant for three uses: downstream analysis, regulatory submissions, and integration with enterprise data systems. A lab that wants to analyze spectrophotometer and plate reader results together, for example, can run both sets of exports through the skill first so that they share a format.